While getting ready for year end, the owner of a small roofing company notices that one subcontractor's name seems to appear twice in the payment records, spelled slightly differently. He wonders whether the two entries will be added together. The tax-prep skill in Anthropic's small-business plugin, which builds the 1099-NEC candidate list from reconciled payee-level payment detail, tells Claude not to merge payees automatically. Names that look alike are flagged, and a human decides whether they belong to one payee or two. The skill illustrates the rule with the same name written with and without a middle initial: "John Smith" and "John A. Smith" get flagged for a human. The roofer's two entries would therefore stay separate, marked for a person to review.